After six months of running a plant-care advice bot through hand-written HTTP calls, its maintainer wants to give the agent stored memory. Her plan is to keep the opt-in header she already sends everywhere and append whatever the new capability needs.

The feature is Memory Stores in Claude Managed Agents, which is in beta, and appending is the wrong move. Memory Stores are enabled by `agent-memory-2026-07-22`, and on memory store endpoints this value replaces `managed-agents-2026-04-01`. A memory store request should carry only:

```
anthropic-beta: agent-memory-2026-07-22
```

If both values go out on a memory store request, the API returns a 400. Her agent and session calls keep `managed-agents-2026-04-01`, including the session call that attaches a memory store. Moving to the Anthropic SDK would make the swap automatic, since it sets `agent-memory-2026-07-22` on `client.beta.memory_stores.*` calls.